**Q: Our network requires a proxy and we only export `ALL_PROXY`. Is that enough for Claude Code to fetch our organization's settings?**

Not for those requests. Claude Code 2.1.323, released November 12, 2026, changed organization settings and policy requests so that they no longer use a proxy set only by the `ALL_PROXY` environment variable. If your network needs a proxy for Claude Code to reach organization settings and policy, set `HTTPS_PROXY`. The change was described for these two kinds of request specifically, so an environment that defined `ALL_PROXY` alone and relied on it for them needs `HTTPS_PROXY` added from that version on.